`beta/organization/claude_tag/bundles` is the Claude Tag API resource for the Bundle object, `beta_claude_tag_bundle`. The object carries a Bundle's name, its description, and its instructions. The access that the Bundle grants isn't part of it, so reading the object doesn't show that access. Like the rest of the Claude Tag API, the resource is in beta and available to Claude Enterprise organizations only.